# How a self-hosted worker carries a memory store through a session

Claude Managed Agents, in beta on the Claude API (beta header `managed-agents-2026-04-01`), can run sessions in sandboxes that you host. A memory store holds the lasting copy of an agent's memories. On a self-hosted environment your own worker process, either the `ant` CLI 1.33.0 or later or `EnvironmentWorker` from the Python, TypeScript or Go SDK, copies stores into the sandbox and syncs changes back.

**Download.** After claiming a work item whose session has stores attached, the worker downloads each store to its `mount_path` (`mountPath` in Java and PHP, `MountPath` in C# and Go). Cloud sessions use the same directory under `/mnt/memory/`, and the session's system prompt describes it to the agent. A store named "User Preferences" appears at `/mnt/memory/user-preferences/`.

**Work and sync.** The agent handles memories with the file tools it already uses in the working directory. Its `write` and `edit` calls alter only the local copy until the next sync. Each sync moves data both ways: changed memories come from the store to disk, and files the agent changed are uploaded. Only store directories take part. The file tools refuse to write elsewhere under `/mnt/memory/`, and whatever a shell command puts there never reaches a store.

**Finish.** When the session ends, or stays idle for the worker's idle limit (60 seconds by default), the worker runs a final sync and then removes the directories it created. That sync can take up to 60 seconds, and changes still not uploaded by then are lost.

Several things match cloud sessions: memory versions, redaction, and viewing or editing memories in the Claude Console. Memory reads and writes show up in the event stream as ordinary tool events.